**Can I trust the model lists that Claude Tag shows in Slack?**

*Q: I'm new here and don't want to pick something my company hasn't approved. When the Claude app in Slack shows me models, do I need to check them against our settings first?*

No cross-check is needed. Every model list that Claude Tag shows in Slack is already filtered to the models your organization allows. That covers two places:

- The direct message model selector on the Claude app's **Home** tab, which appears when model selection is enabled for your organization and sets the model for new one-to-one direct message conversations.
- The models Claude offers to switch to when you ask in a conversation.

Anything that appears in either list is within your organization's allowed set. Claude Tag runs on Team and Enterprise plans.